Duplicate or already existing connections account for three Zoom RTMS status codes: 8, 15 and 16. If the duplicate is a signaling connection, the code is 8, and if it is a media data connection, the code is 16. When all media data connections already exist, the code is 15. The `RTMS_STATUS_CODE` table in the Zoom plugin for Claude names them `STATUS_DUPLICATE_SIGNAL_REQUEST` (8), `STATUS_MEDIA_DATA_ALL_CONNECTION_EXIST` (15) and `STATUS_DUPLICATE_MEDIA_DATA_CONNECTION` (16).